**Where the ticketing token belongs**

Fatima is wiring a help-desk agent to a ticketing server over the Model Context Protocol (MCP). The model writes scripts that file issues, and to get them working she pasted the server's token into a variable that the scripts can read.

That workaround is unnecessary in MCP programmatic tool calling (code mode), where model-written code runs in a sandbox and the host application brokers each call. API keys, authorization tokens and other credentials are held by the host and never exposed to the generated code. The script calls a typed function that carries no secret:

```typescript
await ticketing_createIssue({
  title: "Printer offline on floor 3",
  priority: "low",
});
```

The host intercepts this call and adds authentication when it forwards the request to the MCP server. Fatima should delete the variable from the sandbox and keep the token in her host.